The choice of model, system prompt and tools in Claude Managed Agents (beta) is recorded on a resource called an agent. Suppose an application should run `claude-opus-5-6` as a coding helper with the prebuilt tools, which come from the `agent_toolset_20260401` type. In Python, with `client` as an `Anthropic()` instance, that configuration becomes:

```python
agent = client.beta.agents.create(
    name="Coding Assistant",
    model="claude-opus-5-6",
    system="You are a helpful coding assistant.",
    tools=[{"type": "agent_toolset_20260401"}],
)
```

Afterward `agent.id` holds the identifier that a session references, and `agent.version` holds the version, both returned by `client.beta.agents.create`.